**Compliance API remote session endpoints**

The Compliance API's remote session endpoints cover Cowork sessions started on claude.ai web or mobile. The first route below lists sessions, and the second returns one session's transcript:

```
GET /v1/compliance/apps/sessions/remote
GET /v1/compliance/apps/sessions/remote/{session_id}/messages
```

They arrived on August 3, 2026, in beta for Claude Enterprise organizations and came out of beta on August 26, 2026. Calls use the existing Compliance Access Key with the `read:compliance_user_data` scope, the same credential used by the local session endpoints for sessions on users' machines.